A vendor of hotel front-desk software installs its assistant in whichever cloud each hotel chain already uses. Every request repeats a long property handbook, and the team fears that a cost-saving trick built for one cloud will be missing on another.

Prompt caching, which lets the API resume from an already processed prompt prefix, suits this spread. Through the Messages API it has the status Available, for all models, on seven platforms:

- the Claude API
- Claude Platform on AWS
- Claude Models on Google Cloud (Anthropic managed)
- Claude Models on Google Cloud (Google managed)
- Amazon Bedrock
- Amazon Bedrock (bedrock-runtime)
- Microsoft Foundry

The Messages API requires opting in: the request carries `cache_control`, either at its top level or on individual content blocks, such as the block that ends the handbook.